Lucia is running throwaway experiments on a compiler prototype and wants Claude Code to go ahead with no checks of any kind. Her first thought is to do it directly on her everyday laptop.

The setting that removes the checks is Bypass permissions, one of Claude Code's six permission modes, which govern what Claude runs without asking. It skips all checks and is the equivalent of the dangerously-skip-permissions flag. It comes with a firm warning: run it only inside an isolated container or virtual machine. Lucia should therefore move the prototype into such a container or VM before using Bypass permissions. For hands-off work outside that isolation, the mode to reach for is Auto, where a separate classifier model reviews most actions before they run.